The editor of a parish newsletter keeps receiving drafts full of asterisks, headings and bullets, even though his request names the very formatting he dislikes and forbids it. Anthropic's article "Best practices for prompt engineering for 2026" (November 10, 2025) suggests a different phrasing as its first method for controlling output format with modern AI models: tell the AI what to do instead of what not to do.

In the article's example, the instruction to replace is "Do not use markdown in your response", markdown being the symbols that produce headings, bold text and lists. The suggested version is "Your response should be composed of smoothly flowing prose paragraphs". The first sentence only names something to avoid, while the second describes the finished result. The editor can swap his prohibition for that positive description of the paragraphs he wants.